When a warehouse inventory assistant finds a stock mismatch, it queries the order database, then the shipment log, then the returns table. The developer wants Claude to reason about each result before choosing the next lookup. As a workaround, he sends a separate "reflect on this result" request after every tool call.

Interleaved thinking is the Claude API feature built for this. It lets Claude think in between tool calls, which is the step the workaround imitates. Anthropic launched it in beta on May 22, 2025, the same day as Claude Opus 4 and Claude Sonnet 4. At launch, it was enabled by sending this beta header value with the request:

```
interleaved-thinking-2025-05-14
```

The header carries the date 2025-05-14 although the launch came on May 22, so the string has to be copied exactly as written.